The code behind a developer's own tool never reaches Claude. What the model gets is the schema that the developer supplied and, after a call, the result that the application sent back in a `tool_result` block. This holds for user-defined tools on the Claude API, the client-executed tools where the developer writes the schema, runs the operation and returns its output.